**Q: My code treats `us` and `eu` as the only region codes for Claude's Google-managed data controls. Is that right?**

There are more. In the Claude API's beta Google-managed data controls, which hold a user profile's per-region encryption keys and storage buckets for Claude on Google Cloud's Agent Platform, two further codes exist. Region `sg` is the `asia-southeast1` regional endpoint. Region `global` is the global endpoint, wherever Google serves the request, so a request sent to the global endpoint belongs to `global` regardless of the place that handles it. The list of `us`, `eu`, `sg` and `global` is not fixed either, since Anthropic may add regions.